"It just stops," reports a tester of a school timetabling app. The agent announces that it will use a tool to rearrange rooms, and then nothing follows. The Java developer finds no crash and considers adding a retry.

The likely cause is a deliberate pause. In Claude Managed Agents, a tool call halts for the developer's decision in two cases: its permission policy (the setting for whether a call needs approval) is `always_ask`, or the policy is `auto` and no determination was reached. The session then waits for the client to send a tool confirmation event.

In the Anthropic Java SDK, such a call has an `evaluatedPermission()` equal to `Optional.of(BetaManagedAgentsAgentEvaluatedPermission.ASK)`. The app answers through `client.beta().sessions().events().send(...)` with a `BetaManagedAgentsUserToolConfirmationEventParams` whose result is `ALLOW` or `DENY`. Because `auto` can also pause, that handler is needed even when no tool uses `always_ask`.